A product manager preparing a weekly review doesn't want thousands of individual log lines. He wants totals per service and a sense of how slow requests are. In Datadog, `POST /api/v2/logs/analytics/aggregate` buckets logs by facet, according to the datadog-api skill's reference in Anthropic's claude-tag-plugins repository. The body outline follows, with `|` separating two alternative `compute` entries:

```
{"filter":{...},"compute":[{"aggregation":"count"}|{"aggregation":"avg","metric":"@duration"}],"group_by":[{"facet":"service","limit":10,"sort":{"aggregation":"count","order":"desc"}}]}
```

Here `filter` selects the logs, `compute` names the calculation, and `group_by` names the facet, which in this example is `service`, limited to 10 and sorted by count in descending order. The aggregation functions are `count`, `cardinality`, `avg`, `sum`, `min`, `max`, `median` and the percentiles `pc75`, `pc90`, `pc95`, `pc98` and `pc99`. For totals he uses `count`, and for request time he can use `avg` on `@duration`.